Input tokens and Output tokens are two of the levers, or things to change for a shorter wait, in the `/claude-api latency-optimize` workflow for the Claude API. The Input tokens lever covers making the prompt shorter: what the prompt holds, what could go, and which part of the wait a shorter prompt moves. The Output tokens lever covers work on prompt wording once the model and effort level are settled. Wording has limited reach: it can shorten the wait in some places and cannot in others.